The instructions say to look for a certain list of credentials, but the administrator at an auction house can't find it. The settings page for the connection behind their lot-cataloging assistant simply has no such heading.

A missing **Connect tokens** section is one of three signs that an MCP tunnel in claude.ai is a research preview tunnel. Any one of these identifies it:

- The tunnel's page carries a **Beta** badge.
- The page shows **Beta token**.
- The page has no **Connect tokens** section.

Before replacing the connect token (the credential that the tunnel client reads at startup) on such a tunnel, read the guidance on upgrading from research preview. The Claude Enterprise replacement steps come after that reading. One case takes a different path altogether: if the token leaked, respond to the leaked credential, even on a research preview tunnel.